Hundreds of separate conversations in Claude Managed Agents can run on the same model, system prompt and tools without that configuration being resent each time. The settings are saved beforehand in one versioned object, and every new session carries only a reference to it by ID. This ordering is mandatory: if nothing has been saved yet, there is no ID to reference and no session can begin. The saved object is called the agent, it is created through the `/v1/agents` endpoint, and creating it is step one for any Managed Agents project.